**Handing custom tools to an agent without a subprocess**

An agent built with the Claude Agent SDK in Python receives its custom tools as a bundle, and the bundle is an MCP server that lives in the application's own process. No subprocess is started and no network transport is used. For an async handler named `check_policy_claude` that has been decorated with `@tool`, the function that builds this bundle is `create_sdk_mcp_server`:

```python
from claude_agent_sdk import create_sdk_mcp_server, tool

policy_server = create_sdk_mcp_server(name="expense", tools=[check_policy_claude])
```